Bundled connectors are the MCP connectors that come inside a Claude plugin and give Claude access to an external tool or data source. How they get set up depends on your plan. On Free, Pro, Max and Ultra plans, Claude may connect one when you add the plugin, or ask you to sign in to it. On Team and Enterprise plans, an Owner adds a plugin's connectors for the organization, and you connect each one with your own account.